**Inspect** decides how roles scope Inference hooks, the Claude Enterprise feature that sends requests to your AI security server for verdicts. It sits under **Who is inspected** and becomes available when **Limit by role** is on. Its starting value is **Everyone except excluded roles**. The alternative, **Only selected roles**, suits a trial on part of the organization. An organization uses one mode or the other, so every excluded role must be removed before the switch to **Only selected roles**.